**Any kernel modules to block on a Claude Code runner VM behind the Agent Proxy?**

Two: `smc` and `rxrpc`. When a self-hosted runner runs directly on a Linux VM under the egress rule for the self-hosted Agent Proxy (public beta), keep both modules from loading. Run this on the VM:

```bash
printf 'install smc /bin/false\ninstall rxrpc /bin/false\n' | sudo tee /etc/modprobe.d/claude-runner.conf
```

The command writes one `install` line for each module to `/etc/modprobe.d/claude-runner.conf`. This step is separate from the nftables rule that limits the runner's outbound traffic, and you need both. Put the setting in the VM image, or reboot before you start the runner. The egress check script confirms that the setting is in place.